"Who do I even tell?" That was the question from a developer at a recipe-video captioning service whose scheduled log check ended with exit status `1`. The check is `axt-verify`, Anthropic's open-source verifier for the Access Transparency transparency log on Claude Platform (beta), an append-only, signed record of Access Transparency events.

Status `1` means a verification failure. One cause must be ruled out first. If every new event fails because its inclusion proof does not reproduce the signed root hash, the installed release may be unable to rebuild the log's newest leaf version (the format in which an event is committed). `axt-verify version` prints the release in use.

If that is not the cause, and for any other failure, it is a security finding, not a transient error. Keep the state file and the output, and report it to your Anthropic account representative or Anthropic support at support.claude.com.